`option.WithMaxRetries(0)`, given to `anthropic.NewClient`, disables automatic retries for every request that the client sends to the Claude API. In the Anthropic Go SDK the setting defaults to 2, so passing `0` reduces each call to a single attempt. The option comes from the `github.com/anthropics/anthropic-sdk-go/v2/option` package, and an individual request can still override the value.

```go
client := anthropic.NewClient(
	option.WithMaxRetries(0), // default is 2
)
```